**Limits of allow rules in the TypeScript Agent SDK**

An allow rule is a permission rule that approves a tool call, so the call runs without the TypeScript Agent SDK invoking the `canUseTool` permission callback. That approval has a boundary. Certain actions are ones that no permission mode auto-approves, and an allow rule doesn't pre-approve them either.